In its bundled build, Claude Code's diff mod (the `/diff` pane plugin) switches off the filter drivers named in the repository's own config before every git command that may read the working tree, under these conditions: the sandbox is on, asked for in any settings tier or ran this session; the session is in scrub mode; the cloud, a runner other than the self-hosted runner, or Remote Control started the session; Desktop withholds the folder's settings; or a settings file in any tier can't be read. A kill switch in the bundled build turns this protection off, and git then runs the repository's filter drivers.